**`anthropic_beta_external_storages` (Terraform data source)**

`anthropic_beta_external_storages` is a data source in the Anthropic Terraform provider, which is installed from the address `anthropics/anthropic` and is in public beta. It lists External Storage entries and returns them through `items`, a read-only Attributes List. Because the provider is beta pre-release software, breaking changes may require updates to a configuration that uses it.

```hcl
data "anthropic_beta_external_storages" "all" {}
```

The entries are then available as `data.anthropic_beta_external_storages.all.items`.